Code with Claude London: Extended was an Anthropic event dated 20 May 2026 and held in London. It was a second event, following Code with Claude, and it was meant just for independent developers and early-stage founders. Three kinds of content made up the programme: founder stories, builder deep-dives, and laptops-open workshops from Anthropic's Applied AI team.